Up to 24 hours can separate the `iat` and `exp` claims of a token issued to an Azure managed identity. That span breaks the Claude API's Workload Identity Federation exchange when the federation issuer (Anthropic's record of your Microsoft Entra tenant) still allows only one hour by default, or the `7500` seconds that the **Connect workload** wizard in the Claude Console configures. The symptom is a `401` `authentication_error` reading `Authentication failed`. To fix it, edit the issuer and raise `max_jwt_lifetime_seconds` to `86400`.